# The report-builder Skill in Anthropic's Small Business Plugin

Anthropic's Small Business plugin, published in the GitHub repository anthropics/knowledge-work-plugins, includes a skill called report-builder. A skill is a set of written instructions that Claude follows for a particular kind of job. This one takes a plain-English description of a recurring report and makes the report repeatable. It defines the metrics, pulls them from whatever data sources are connected, delivers a chat summary together with an XLSX workbook, and saves the definition so that the same report can rerun on demand or on a schedule.

The intended user is a small business owner who asks for a report, a dashboard, a KPI (key performance indicator) pack, a metrics summary or recurring numbers. Typical subjects include "sales by location versus last year," AR aging (accounts receivable sorted by how long they have been unpaid) and labor as a percentage of revenue. The skill's description says to use it even when the owner names metrics without saying the word "report," as in "can you track this every week."

Because definitions are saved, the first instruction is to look for one. Claude is told to read `reference/saved_reports.md` and also to check the working directory for `report-definitions.md`, which is where definitions land when the skill folder isn't writable. An owner who says "same report as last time" or "run the weekly one," or who names a report that already has a definition, is not interviewed again. The skill skips straight to pulling the data.

Connected tools are optional. The skill treats having no connectors at all as "a supported path, not a failure": Claude asks for a CSV or XLSX export, reads it, and builds the identical report from that file.